**`rbac_group_grants_owner_access` error**

`rbac_group_grants_owner_access` is an HTTP 400 error code, found in `error.details.error_code`, from the Claude API's Create Invite endpoint (`POST /v1/organizations/invites`). It is returned when a role attached to an RBAC group in the request grants owner access. The API does not add members to such a group, either directly or through an invite. It also does not remove the group's members or delete the group. The change has to be made in the organization's admin settings in Claude.